A `.reg` file from the **Export** menu of Claude Desktop's configuration window needs a check before it is deployed to Windows devices for Claude for Government. The line in square brackets should name `HKEY_LOCAL_MACHINE`, and the administrator changes it if it does not:

```text
[HKEY_LOCAL_MACHINE\SOFTWARE\Policies\Claude]
```

If the values land under `HKEY_CURRENT_USER`, the app asks each user after sign-in to allow the gateway address, which is the address Claude for Government gives the app for model inference.